Counsel for a construction subcontractor is preparing two letters to the same general contractor. One offers to resolve an overdue balance by compromise, and the other simply states that the money is owed. She is unsure whether either needs a special heading at the top. The `demand-draft` skill, in the litigation-legal plugin of Anthropic's claude-for-legal repository, calls this the marking and raises it before drafting: does the letter need a "without prejudice" or "without prejudice save as to costs" marking? According to the skill, settlement communications do need one, while assertions of claim often don't. By that guide her compromise offer calls for a marking and her bare claim may not. The skill warns that jurisdiction matters and says to ask if unsure. Her answer decides whether the `Without prejudice` header appears on the draft or is left off.